**Did you create the file, or did it come in the archive?**

Origin determines how a file crosses a Docker Compose upgrade of self-hosted Claude Managed Agents. `.env` and `compose.config.yaml` are copied as settings. Beyond those, a file that shipped with the previous release and was later edited shouldn't be pasted over its successor, as the new release's changes would be lost; redo the edit instead. A file of your own making can be copied, though relative paths inside your Compose files need a check after they land in the new Compose directory.